To connect a product analytics tool, a user of Anthropic's marketing plugin can rely on the included Amplitude MCP server or turn to Mixpanel or Google Analytics, which the plugin names as other options. The plugin is kept in the GitHub repository anthropics/knowledge-work-plugins. Whichever tool is connected, the plugin's files refer to it by category through the placeholder `~~product analytics`.